**Q: My team already has piles of written process docs, so I figure Scribe MCP is just one more way to hand Claude that kind of documentation. Am I reading it right?**

Not as its Claude marketplace listing describes it. The listing says that connecting Scribe securely gives Claude "a structured record of how your team’s work actually gets done, built from real work rather than documentation." The distinction it draws is about origin: the record comes from real work. The listing also calls this record "the info your AI programs are missing", which is its own characterization of what Scribe MCP supplies. Documents are still within reach, since Claude can search Scribe guides and documents through the connection, alongside exploring mapped workflows and reviewing ranked automation opportunities.